**Out-of-range versions and broken policy in Claude Code refusals**

A Claude Code install newer than `requiredMaximumVersion` is reported with the same reason as one older than `requiredMinimumVersion`: `"version_below_minimum"`. Broken policy gets a different reason. If the managed settings hold an error that prevents startup, or an admin source couldn't load for a cause other than a denied read and left organization login or provider enforcement uncheckable, the reason is `"policy_invalid"`. Both strings are values of `error.type`, which appears only on `claude_code.managed_settings_resolved` OpenTelemetry events whose trigger is `"refused"` (the event needs v2.1.274 or later).